Claude Code reaches Claude Models on Google Cloud (Anthropic managed), the Claude API that Anthropic runs, through a Google Cloud project, and it can complain that it was never told which project to use. Supply the project ID in the environment variable `ANTHROPIC_GOOGLE_CLOUD_PROJECT`, either in your settings or in the shell or CI job that runs Claude Code. A restart of Claude Code follows. Those two steps are the remedy for the error `No project was given`.